**Q: Our cost calculator hardcodes prompt cache reads at 10% of input price for every Claude model. A teammate says that's off. Is it?**

Your teammate is right: the cache read rate depends on the model. As a share of each model's base input price:

- 2.5% on Claude Fable 5.2, Claude Mythos 5.2, Claude Fable 5.1 and Claude Mythos 5.1
- 5% on Claude Opus 5.6, Claude Opus 5.5, Claude Sonnet 5.6 and Claude Sonnet 5.5
- 10% on other models, such as Claude Sonnet 4.6

A flat 10% gives the correct $0.30 per million tokens for Claude Sonnet 4.6, whose input costs $3. It overstates read costs twofold on the 5% models and fourfold on the 2.5% models, so have the calculator look up the rate by model.